**Q: Could the same technique power both a "similar articles" widget and a check for odd-looking log messages? I'm a front-end person, so go easy on me.**

Yes, and the technique is text embeddings. An embedding represents a piece of text as numbers, and those numbers let you measure semantic similarity, meaning how close two texts are in what they say.

Search, recommendations, and anomaly detection are all typical applications. Your "similar articles" widget is a recommendation task, and spotting log messages that are unlike the rest is anomaly detection. If the rest of your app runs on Claude Platform, you will get the embeddings from an outside provider such as Voyage AI by MongoDB, because Anthropic does not offer its own embedding model.